**Incident review: stale rows in our Claude Academy mirror**

*Background.* A nightly Python job copies Claude Academy enrollments (each is one member's record in one course) from the Admin API into a reporting table. We are a Claude Enterprise organization without HIPAA readiness enabled, which the endpoint requires, and the job uses an Enterprise Admin API key with the `read:academy` scope. It stores the largest `updated_at` read so far and sends it on the next run:

```python
enrollments = client.organization.academy.enrollments.list(
    updated_at_gte="2026-10-08T18:04:10.250000Z",
    order_by="updated_at",
    order="asc",
    limit=1000,
)
```

*Symptom 1: duplicated rows.* The job inserted every result as a new row. The `updated_at_gte` filter can return enrollments that haven't changed, and changed enrollments were already in the table as well. An enrollment's `id`, such as `acen_01HXYZABCDEFGH`, survives every change, so the job now updates the row with that `id` and inserts only when none exists.

*Symptom 2: a former employee still listed.* The filter says nothing when an enrollment leaves the list. That happens, for example, when a member leaves the organization or deletes their Claude Academy data. Our job had no way to learn of the departure from filtered results.

*Symptom 3: an outdated email address.* A change to an email address or a course title might not bring the enrollment back through the filter. The same is true when a member rejoins the organization.

*Actions.* The nightly run keeps the filter. We added a weekly run that omits `updated_at_gte`, overwrites rows by `id`, and removes any row whose `id` no longer appears.